What Claude may do inside a user's Zoho CRM is limited to what that user's account allows. The limit exists because each action is governed by the role and permissions the user holds in Zoho CRM. Sign-in is handled with OAuth. These are the access rules stated in the Claude marketplace listing for the Zoho CRM connector.